**If I turn off Allow network egress for our Claude Team organization, does file creation become useless? And does that mean nothing can leave at all?**

Neither is true. With Allow network egress toggled off, Claude's code execution and file creation keeps working: Claude can still build Excel models, create presentations and analyze data. What changes is that Claude has only the pre-installed packages to work with, and code running in its sandbox has no internet access. The setting doesn't seal every route, though. Connectors and artifacts can still send data even while network egress is off. This behavior applies to both Team and Enterprise organizations, where owners control the toggle.